`httpx2` is the maintained fork of the `httpx` HTTP library, and it serves as the HTTP layer of the `anthropic` Python SDK in version 1.x. The 0.x releases of the SDK used `httpx` to reach the Claude API. Switching to the fork is one of the main differences between the last 0.x release and 1.x.